**Q: Once the Finance Email Tracker has recorded a transaction, what does it do to the email, and what comes back if something throws?**

This example TypeScript listener, from the UI State and Components Specification of the email-agent demo (anthropics/claude-agent-sdk-demos), saves the dashboard state first and then applies two labels, using the category from its AI `classification`:

```typescript
await context.addLabel(email.messageId, 'Finance');
await context.addLabel(email.messageId, `Finance/${classification.category}`);
```

It then returns `executed: true`, with `actions` listing `labeled:Finance` and `labeled:Finance/<category>`.

Errors are caught rather than rethrown, because the handler's body sits in a try/catch. A failure produces an ordinary `ListenerResult` with the error message in `reason`:

```typescript
return {
  executed: false,
  reason: `Error: ${(error as Error).message}`
};
```

Since labeling follows the save, an error from `addLabel` yields `executed: false` after the state has already been written.